**Server-side vs client-side refusal fallback for Claude in Java. Which one do I pick?**

Decide by what your provider supports. Both forms address the same behavior: without a fallback, a refused request simply stops.

The server-side form is the `fallbacks` parameter on the beta messages call. In the Java SDK you enable it on the beta `MessageCreateParams.builder()` with `.fallbacksDefault()` and `.addBeta(AnthropicBeta.SERVER_SIDE_FALLBACK_2026_07_01)`. New Claude Fable 5.2 (`claude-fable-5-2`) code should include it by default.

The client-side form is `BetaRefusalFallbackInterceptor`, intended for providers that lack server-side support. A working demonstration sits in the Java SDK repo at `anthropic-java-example/src/main/java/com/anthropic/example/FallbacksExample.java`.